To get a code review in Claude Code from an agent that has no ability to change files, a prompt saying "don't edit" is only a request. An enforced limit comes from a custom subagent whose tool list omits editing. Save this as `.claude/agents/reviewer.md`:

```markdown
---
name: reviewer
description: Reviews changed files against the spec they were built from. Use after implementing a feature, before opening the PR.
tools: Read, Grep, Glob
---
You're reviewing code you didn't write. Compare the changed files against the spec you're given,
check that every requirement is implemented and the listed edge cases have tests,
and report only the gaps that affect correctness. Skip style.
```

Asking Claude to `have the reviewer compare the rate limiter against SPEC.md` brings its findings into the main session, where Claude can fix them. The restriction comes from the line `tools: Read, Grep, Glob`.